**Getting the ruleset and the repair history in one call**

To see both what Claude compiled and which validation problems came up in each round, you unpack two results from a single call. The first has the keys `rules`, `derived_fields` and `uncompilable`. The second is a series of entries with `round` and `problems`, where empty `problems` means a clean round.

```python
compiled, attempts = compile_policies(policies, schema, context_schema)
for a in attempts:
    status = "clean" if not a["problems"] else json.dumps(a["problems"])
    print(f"round {a['round']}: {status}")
```

The Python function providing this in the Claude Cookbook content moderation guide is `compile_policies`.